Anthropic's "Terms of Service Updates" article, which covers the Consumer Terms of Service changes effective April 15, 2024, opened with a statement about why Anthropic revisits its policies and terms. Anthropic said that it reviews them to ensure it is providing the highest level of protection and clarity for its users. The summary of key changes followed that statement.